**Q: AWS Cost Explorer just gives me a lump CCU figure for Claude Platform on AWS. Where's the detail? Same question for Foundry.**

AWS Cost Explorer shows aggregated Claude Consumption Units (CCUs), the $0.01 USD unit in which marketplace usage is invoiced, so a combined figure is what you should expect there. For a real-time breakdown of Claude Platform on AWS costs, open the Claude Console, which you access through the AWS Console.

With Claude in Microsoft Foundry, cost visibility comes from Azure Cost Management. Like Cost Explorer, it displays aggregated CCU.